# Worked example: adding a host to a Claude Tag bundle credential

A support team's Claude Tag bundle contains a `bearer` credential for its billing service. A credential lets Claude call a service without seeing the secret, and it applies to a list of hosts. An engineer wants to add a second host through the Claude Tag API (beta, Claude Enterprise plan), by sending `POST /bundles/{bundle_id}/credentials/{id}`.

**First attempt: `credential_auth_required`.** The engineer sent only the new host. An update must carry the secret when it adds a host, and also when it changes a setting in `auth`. Reading the credential doesn't return its secret, so the engineer fetches it from the team's secrets manager and includes it. For a `bearer` credential the `auth` object looks like this, and it must list every header needed, since the new list replaces the old one:

```json
"auth": {
  "type": "bearer",
  "headers": [
    {"name": "Authorization", "value": "Bearer <billing API key>"}
  ]
}
```

**Second attempt: `credential_host_restricted`.** One of the organization's bundles blocks the new host. The engineer can leave the host out, or find out why it's blocked before touching the entry. This request lists one bundle's domain entries, which allow or block hosts:

```bash
curl "https://api.anthropic.com/v1/organizations/claude_tag/bundles/$BUNDLE_ID/domains" \
  -H "x-api-key: $ANTHROPIC_API_KEY" \
  -H "anthropic-version: 2026-10-21" \
  -H "anthropic-beta: experimental-claude-tag-2026-10-21"
```

The engineer finds the block entry, asks around, and learns that it is no longer needed.

**Changing the entry: `domain_read_only`.** Some entries can be changed only in claude.ai, and this code directs the engineer there. Had the credential update returned `credential_read_only`, the remedy would have been the same: edit the credential in claude.ai.